"We want the answers to be better" is the whole brief for a ferry operator's timetable assistant built on the Claude API. The developer judges quality by skimming a few replies and has no score of any kind.

Two consecutive stages apply here, and their order matters. Eval-building comes first: it gives the developer a way to measure the Claude-powered app, meaning test cases and a score. Eval hill-climbing, reached through the `/claude-api hillclimb` command, starts where eval-building ends. It assumes that the measurement exists and uses it to move a number, by running the eval, reading failures, changing the codebase and running again.

The ferry developer is still at the first stage. Once timetable questions can be scored, hill-climbing has something fixed to work against, whether the chosen number is quality, cost or latency.